**Q: I finished CORS on the MCP endpoint for our Claude for Outlook connector. Surely the OAuth side doesn't need it as well?**

It does. For a connector that users sign in to from the Claude Office add-ins on a third-party platform, the authorization server needs CORS too. Its metadata and token endpoints must return `Access-Control-Allow-Origin`; the browser doesn't send a preflight for those requests. The registration endpoint needs more: it must return `Access-Control-Allow-Origin`, answer the preflight, and allow `content-type`. When that registration endpoint is on the MCP server's own origin, it must also allow each name in the entry's `headers`.